A fitness-coaching app's configuration-management tool declares every path its services use, so an engineer added `/mnt/memory/user-preferences` to the list of directories to create. Ever since, jobs for the coaching agent have failed on that host.

The directory belongs to a memory store in Claude Managed Agents (beta on the Claude API), and on a self-hosted host only the worker process should create it. When the worker claims a session, it makes each store's `mount_path` directory (`mountPath` in Java and PHP, `MountPath` in C# and Go). It removes that directory when it finishes with the session. If anything already exists at the path, even an empty directory, the worker fails the work item.

The fix is to drop the entry from the configuration and clear the pre-made directory from the host. The parent, `/mnt/memory`, stays declared and writable by the worker's user.